A user who types "diligence call prep" or "expert call questions" is using a trigger phrase for one of Anthropic's private-equity skills. The same holds for "prep for management meeting", "customer reference questions" and "meeting prep for [company]", where the bracket stands for the company's name. These phrases signal that a due diligence meeting or call is coming up, and the skill they trigger, meant to run before that meeting, is dd-meeting-prep in the anthropics/financial-services GitHub repository.